**Handover note: the user profile admin scripts**

You are inheriting the scripts that manage our Claude Platform user profiles. Each profile represents one end customer and has an opaque `uprof_` ID that we send on that customer's requests.

*Credentials.* The scripts need an access token for our organization with the `workspace:developer` scope, and the token's owner needs a sufficient role. If you run them as yourself, your organization role has to be developer, admin, owner, or primary owner. The nightly run uses a service account, which qualifies with developer or admin held in either the organization or the workspace.

*Creation.* This is the Python SDK call:

```python
client = anthropic.Anthropic()

profile = client.user_profiles.create(
    external_user_details={"reference_id": "cust-8f2a1c", "country": "US"},
)

print(profile.id)
```

Save `profile.id` on the customer record and send no other ID. Occasionally you will find two profiles for one customer. That happens when the create call times out and the SDK retries it. The extra profile does no harm, and you may delete it.

*Dedicated workspaces.* Two customers have a workspace of their own with a profile attached. An attachment is made by setting `user_profile_id` in Create Workspace or Update Workspace. From then on, all inference requests through that workspace must carry exactly that ID. The API rejects a request that names another profile, and it also rejects one that names none, so keep ad hoc requests without the ID out of those workspaces.

*Offboarding.* Check for an attachment before deleting anything. An attached profile cannot be deleted until its workspace has been archived, and there is no way to reverse the archive. Confirm that nobody still needs the workspace before you start.